**Questions and answers on Claude's context editing and memory tool**

*When did these features appear, and what were they meant to do?*
Anthropic introduced them on the Claude Developer Platform on September 29, 2025. Context editing clears stale tool calls and results from the context window, and the memory tool stores information in files outside it. Anthropic said that with Claude Sonnet 4.5, then its latest model, developers could use them to build agents that perform better on long-running tasks and neither hit context limits nor lose critical information.

*Who is responsible for the stored memory data?*
The developer is. The memory tool runs entirely client-side through tool calls, and developers manage the storage backend. They have complete control over where the data is stored and how it is persisted.

*Does the model itself keep track of its remaining context?*
Anthropic said Claude Sonnet 4.5 has built-in context awareness: it tracks available tokens throughout conversations to manage context more effectively. The company described this as enhancing both capabilities.

*How much can context editing cut token use?*
In a 100-turn web search evaluation that Anthropic reported at the launch, token consumption dropped by 84%. In the same test, context editing let agents finish workflows that context exhaustion would otherwise have caused to fail.

*How would a research or data processing agent use the two together?*
In Anthropic's research use case, memory holds key findings and context editing removes old search results, building knowledge bases that improve performance over time. In its data processing use case, agents put intermediate results in memory while context editing clears raw data, so they can handle workflows that would otherwise exceed token limits.